**Q: Presumably only the internet-facing container in the Claude Platform MCP tunnel stack is locked down, and the one-off setup job runs with normal privileges?**

All three services get the same treatment. In the reference Docker Compose file for MCP tunnels (research preview), `setup`, `cloudflared` and `mcp-proxy` each carry this block:

```yaml
user: "65532:65532"
read_only: true
security_opt:
  - no-new-privileges:true
cap_drop:
  - ALL
```

Each one therefore runs as a non-root user with a read-only filesystem, privilege escalation disabled and every Linux capability dropped. Their images are pinned by SHA-256 digest as well. Treat the file as one reference approach: you are responsible for adapting it to your organization's security requirements.